**Q: My agent on Bedrock paused because an MCP server wants the user to sign in somewhere. What replies can my app send back?**

In Claude Managed Agents on Amazon Bedrock (beta), that pause is an MCP elicitation, reported as an `agent.mcp_elicitation` event. Your application answers it with a `user.mcp_elicitation_response` event, which names the elicitation's id in `mcp_elicitation_id`. Its `response.type` takes one of three values:

- `accept`: asks the service to make the tool call again.
- `decline`: the person said no.
- `cancel`: the person left without choosing.

Both `decline` and `cancel` end the waiting tool call with an error result, so they differ only in what they say about the person. More response types can be added later. If you read one that you don't recognize, treat the elicitation as answered.